A genealogy website has an open stream for each scanned family history that a member contributes. The Java developer wants to send that stream to Claude Platform, but can't see where the document's name and type are supposed to go.

In the Anthropic Java SDK, methods that accept files receive them as a `MultipartField`, a class in `com.anthropic.core`. Its builder carries all three pieces: `.value(...)` takes the stream, `.filename(...)` takes the name, and `.contentType(...)` takes the media type. The finished field is handed to `FileUploadParams.builder().file(...)`:

```java
import com.anthropic.core.MultipartField;

FileUploadParams params = FileUploadParams.builder()
    .file(
        MultipartField.<InputStream>builder()
            .value(scanStream)
            .filename("family-history.pdf")
            .contentType("application/pdf")
            .build()
    )
    .build();

FileMetadata fileMetadata = client.files().upload(params);
```

In this example `scanStream` is the site's own `InputStream`. The type argument sits before the method name, as `MultipartField.<InputStream>builder()`.